**Q: My Claude apps gateway logs a warning about `serve_to_desktop` at startup. What does it mean, and how do I get rid of it?**

While your Claude apps gateway policies use the legacy `cli` key, a boot warning naming `serve_to_desktop` tells you that those settings aren't reaching Claude Desktop's Code tab. You have two ways forward.

To cover the Code tab, switch to the `code` key (Claude Code v2.1.296 or later on the gateway server) once users' machines meet the conditions for applying `code` settings there, and delete any `serve_to_desktop` line in that edit.

To stay on `cli`, silence the warning by setting the key to `false` beside `cli` in a policy:

```yaml
managed:
  policies:
    - match: {}
      cli:
        permissions: { deny: ["Read(./.env)"] }
      serve_to_desktop: false
```

Under `cli`, the Code tab still gets only derived settings.